`agentpolicy promote` and `agentpolicy shrink` print diffs of an agent's starting network policy, `policy.yaml`, in the openshell-policy quickstart of anthropics/claude-quickstarts: promote for grants that sessions were given and used, shrink for starting grants that went unused. The quickstart's README states that neither command belongs on a schedule with `--apply`. It offers two alternatives: run them by hand, or have a job open a pull request with the diff.